**Q: There seem to be two beta headers for changing tools mid-chat. I'm on Microsoft Foundry with Claude Fable 5.2 and want to remove a tool once setup finishes. Which header?**

Send `inline-tools-2026-09-15`. That's the header for mid-conversation tool changes (beta) on Microsoft Foundry, and also on the Claude API, Claude Platform on AWS, and Claude Models on Google Cloud (Anthropic managed). With this feature, you add or remove tools in a `role: "system"` message and leave the `tools` field untouched. That matters on Claude Fable 5.2, where editing `tools` before an earlier thinking block fails the API's prefix check with a 400 error.

The other header, `mid-conversation-tool-changes-2026-07-01`, works for changes that name a tool by reference, and only on the platforms that support it.